**How to get a Claude application eval ready for its first paid call**

These steps come before an eval (inputs, a runner and a grader) sends anything to the Claude API, followed by one step for pricing the full run.

1. **Settle data handling if the inputs come from production traffic.** Retention and PII (personally identifiable information) questions are mandatory in that case. Answer them before any data is pulled. Raising them after the input file has been committed is too late.
2. **Show the inputs to the person who will rely on the results.** Wait for a sign-off that these are the cases that matter. Forty generated examples may look convincing, but if that person never saw them, the resulting score will not be believed.
3. **Get a second sign-off on the grading method.** A rubric that reads sensibly still needs the same review as the inputs.
4. **Close open design questions and obtain an explicit go-ahead.** A pilot, a small trial run, is still made of paid calls. Sliding from refining the rubric to having already run it damages trust faster than it spends tokens, so the OK comes first even for a handful of cases.
5. **Price the full run from the pilot, if a cost estimate is wanted.** Run at least one measured pass, read the `usage` data, and multiply up to the full set of cases. The base figure has to come from the pilot and not from a survey of historical logs. Guessing is a poor substitute, since guessed token counts commonly miss by 3-10×.